The Clinical Trial Forecast skill, from Anthropic's `anthropics/life-sciences` repository, estimates a registered trial's probability of success in five phases. In order, they are Registry, Trial cards, Research, Model and Report. The steps are not all handled by one agent. Separate sub-agents, meaning helper agents that receive individual steps of the workflow, carry out each one, so no agent checks its own work.